**Q: We have about 350 company skills for the Claude Office add-ins, served from our bootstrap endpoint. Which config key raises the cap so they all load?**

There isn't one. In Claude for M365 deployed through a third-party platform (Amazon Bedrock, Google Cloud Vertex AI, Microsoft Foundry, or an LLM gateway), your bootstrap endpoint can return a `skills` array of admin-provisioned skills. The add-in keeps the first 200 skill names in array order, and no setting changes that number.

Skills that users upload and the built-in skills are outside the count, so all 200 slots are available for your admin-provisioned ones. Because position decides what survives, sort the array so your most important skills come first. With 350 different names, the last 150 are dropped.